`speed` is a field of the `model` object on an agent in Claude Managed Agents (beta). Giving it the value `"fast"` turns on fast mode for that agent. The model named in `id` must be one that supports fast mode on Claude Managed Agents, and fast mode carries premium pricing. This `model` object enables it for Claude Opus 5.5:

```json
{"id": "claude-opus-5-5", "speed": "fast"}
```